**Finding leftover files after a chat is gone**

*My plan for Claude Enterprise: delete the chat with the Compliance API, then look up whichever files Claude handed the user in that chat and clean up the survivors. Which call lists them?*

Reverse the order, because once a chat is deleted no Compliance API endpoint lists its remaining files by chat. Call Get chat messages while the chat still exists and save every ID that starts with `claude_file_`. Look in two places: `generated_files`, and `files` on assistant messages. After the chat is deleted, Get chat messages stops returning those IDs. Even the list you gather beforehand has a limit, since the endpoint might not list every file that remains. The saved IDs are what you later pass to Delete file.